**Nested or flat: picking a response format for Claude Desktop configuration**

Claude Desktop takes the configuration from an organization's bootstrap server in two shapes, nested or flat, and works with both. The nested shape, which has a discriminated `inference` object, is recommended and is defined by `/third-party/claude-desktop/schemas/bootstrap-config-v2.schema.json`. The flat shape keeps managed-configuration key names at the top level and is defined by `/third-party/claude-desktop/schemas/bootstrap-config-v1.schema.json`. To learn which keys a server may set, consult these machine-readable JSON Schemas; they share their origin with the configuration reference and are refreshed at every release.